**Type mismatch on `e.headers().values(...)`**

*Assigned it to a `String`. Won't compile. Anthropic Java SDK. Why?*

That method returns a list, not a single string. In the Anthropic Java SDK, `AnthropicServiceException` is the class that every exception for an API error response extends. Its `headers()` method exposes the headers of that error response, and `values(...)` takes a header name and returns that header's values as a list. Iterate over the result instead of assigning it to a `String`:

```java
try {
    client.messages().create(params);
} catch (AnthropicServiceException e) {
    e.headers().values("retry-after")
        .forEach(value -> IO.println("retry-after: " + value));
}
```

Here `client` is an `AnthropicClient`, and `params` holds the message request. Make sure that the catch names `AnthropicServiceException`, since that is the class to catch for reading the headers of a Claude API error response.